`SessionCreateParams.builder()` in the Anthropic Java SDK is where vaults are attached to a Claude Managed Agents (beta) session. A vault holds credentials for the URLs of the MCP servers that the agent declared, and a session can attach one or more vaults. The method is `.addVaultId(...)`, used alongside the agent, environment and async tools settings.

```java
var session = client.beta().sessions().create(SessionCreateParams.builder()
    .agent(BetaManagedAgentsAgentParams.builder()
        .id(agent.id())
        .version(agent.version())
        .build())
    .environmentId(environment.id())
    .asyncTools(BetaManagedAgentsSessionAsyncToolsEnabledParams.builder().build())
    .addVaultId(vault.id())
    .build());
```